Reviewing a junior colleague's AI-drafted memo, Judith finds citations that look right but that she can't easily trace, along with confident sentences that cite nothing and blend in with the rest.

Two pieces of wording in the Claude Cowork prompt address these problems. The first is naming the source: writing "via Thomson Reuters" routes the search to authoritative content, so citations are verifiable instead of merely plausible. The CoCounsel Legal (Thomson Reuters) connector is what surfaces that case law and regulatory guidance. The second is requiring support throughout, with the line "Cite every proposition to the source you relied on." That forces the memo to show its work, and Judith can spot an unsupported sentence at a glance. She asks her colleague to put both into the next research prompt.